A beekeeping cooperative uploads a spreadsheet of supplier links and asks its purchasing agent to open each one. The agent, on a self-hosted Claude Managed Agents server with web tools enabled, reads the file but fetches none of the pages.

The `web_fetch` tool accepts a URL from only four sources:

- a user message
- a custom tool result
- a search result
- a fetched page

A URL that appears only in a file, a system prompt or an MCP tool result doesn't qualify. The spreadsheet is a file, so its links can't be fetched as things stand.

The developer's fix is to have the application send the supplier URLs in a user message. Links that the agent then finds on those fetched pages also qualify. Each fetch adds a model request that the inference provider bills.